**How big a PDF can I throw at the Claude API in one go? I've got three 250-page manuals I'd love to send together.**

Two limits apply. The request size can be at most 128 MB on the first-party Claude API, and that figure varies by platform. The page count can be at most 600 per request, dropping to 100 when the request's context window is under 1M tokens.

Both limits are measured on the entire request payload, including any other content sent with the PDFs, so they aren't allowances per file. Your three manuals add up to 750 pages, which exceeds 600 even though each one is below it. Spread them across requests. For large files, uploading with the Files API and referencing by `file_id` keeps the payload small.